**An agent that builds a knowledge base over many sessions**

An agent that should accumulate knowledge from one session to the next needs one short addition to its Claude API request. Inside the `tools` array goes an object with two keys and no input schema, because tools that Anthropic provides come without a schema for you to write. That object is `{"type": "memory_20250818", "name": "memory"}`, and it enables the memory tool on Claude 4 and later models. Choosing a name of your own, such as `notes`, is not an option, as the value has to be `memory`. The file operations themselves run in your application.